An interior-design chat app lets customers upload room photos and a floor-plan document at the start. After the app condenses a long session, a customer asks about the window in the second photo, and the photo is no longer in the conversation.

This follows from on-demand compaction, a Claude API beta (header `compact-2026-09-04`). A request with the `compaction` parameter returns a block holding a text summary, and that block replaces the summarized messages. Four kinds of content inside those messages are gone afterward: images, documents, `container_upload` blocks, and fetched URLs.

The design app needs to bring back whatever later turns depend on. It can re-upload the photo and floor plan in a message after the compaction block, or restate the relevant details, such as room dimensions, as text.